`tools`, `skills`, `multiagent`, `description` and `system` are read-only attributes of the Anthropic Terraform provider's `anthropic_beta_bedrock_agent` data source for a Managed Agents agent on Amazon Bedrock. `tools` lists the agent's tool configurations with every default filled in. `skills` lists the folders of skills available to the agent. `multiagent` is the multiagent orchestration configuration and is null when the agent is single-threaded. `description` and `system`, the system prompt, are null until set.

```hcl
data "anthropic_beta_bedrock_agent" "example" {
  agent_id = "<agent ID>"
}

output "tools" {
  value = data.anthropic_beta_bedrock_agent.example.tools
}
```